**My eval is too noisy to tell two Claude prompts apart. I assume the only fix is writing a lot more test cases?**

More cases is one fix, and it is the second cheapest. When the noise floor (the half-width of the paired-difference 95% confidence interval) is too large, the levers in order of cost are:

1. More reps, meaning repeated runs of each case. This is the cheapest, and paired designs make reps go further.
2. More cases.
3. A pairwise or continuous metric in place of a binary pass/fail one.
4. Trimming to the discriminating cases (those that separate the variants) for iteration, with a confirmation run on the full set at the end.

Start by considering reps before you invest in authoring new cases.